**Why is `auto_raise` null for most members in my Claude API spend summaries?**

It is filled in only when two conditions both hold. In the `SpendSummary` object, `auto_raise` is the automatic raise of the limit that `spend_limit_id` identifies. It is `null` unless `source` is the member's own per-user limit (type `user`) and that limit has an automatic raise.

So you see `null` when `source` is anything other than the member's per-user limit, and also when the per-user limit has no automatic raise. When present, it looks like this:

```json
"auto_raise": {
  "expires_at": "2019-12-27T18:11:19.117Z",
  "reverts_to": {
    "amount": "50000",
    "type": "amount"
  },
  "spend_limit_increase_request_id": "spend_limit_increase_request_id"
}
```

To work out which case applies to a member, check the `type` inside `source` first.